**Q: I saw "Claude Models on Google Cloud (Anthropic managed)" mentioned. Is that Google hosting Claude, or Anthropic? Who sends the bill?**

Anthropic runs it, and Google Cloud bills for it. Claude Models on Google Cloud (Anthropic managed) is the Claude API itself, operated by Anthropic, which you reach through your own Google Cloud project. The responsibilities are split: Anthropic runs the API, while Google Cloud takes care of access and billing.

Pay attention to the "(Anthropic managed)" part of the name. Google Cloud has two offerings for Claude models, and this is one of the two, so confirm which one your team uses before following any setup instructions.